**Q: I already use Claude Code daily. My understanding is that Warp does more than host it in a terminal window, and can actually hand it work. Do I have that right?**

You do. Anthropic's Warp case study describes two ways Warp works with Claude Code beyond providing a place to run it. First, Warp can spawn Claude Code as a sub-agent, meaning an agent started to handle part of a job, for parallel work across a codebase. Second, Warp has a code review feature that lets users send comments directly to Claude Code in the terminal, so review feedback reaches the agent in the same environment where it is running.